**I just created a memory store with the Claude API beta. What comes back, and which piece do I need to hang on to for my sessions?**

A successful `POST /v1/memory_stores` returns a `BetaManagedAgentsMemoryStore` object with eight fields:

- `type`, always `"memory_store"`
- `id`, the store's unique identifier
- `name`, `description` and `metadata`
- `created_at` and `updated_at`
- `archived_at`, which is `null` unless the store has been archived

The timestamps use RFC 3339 format, for example `2019-12-27T18:11:19.117Z`. Keep the `id`. It has the form `memstore_...`, and it's the value you supply to attach the store to a Managed Agents session, where the store mounts as a directory that the agent can read and write.